If tracing, APM instrumentation or an HTTP mocking library stops seeing Anthropic Python SDK requests after an upgrade from `0.x` to v1, with no error raised, the cause is likely the new HTTP layer. These tools hook the `httpx` package, while v1 sends requests through its fork, `httpx2`, so they must be pointed at `httpx2`. Beyond such tooling, the change matters for code that passes `httpx` objects into the SDK or examines those it returns. A client configured only with plain values like `max_retries=3` or `timeout=30.0` probably works as is.